Every morning at five, a ski resort's snow-report writer calls the Claude API for each of its lifts and trails. When a call returns 429, the script resends it immediately, again and again.

A better loop reads the response first. If the 429 carries a `retry-after` header, its value is the number of seconds to wait before the next attempt, so the script should pause for that long and then resend.

Going over a per-minute rate limit is not the only cause of a 429. A sharp increase in usage can trigger one too, through a ramp limit, which caps how fast an organization's token usage on a model can grow. Each model has its own ramp limit. If the resort later moves this heavy morning job to a different Claude model, it should shift the traffic gradually instead of all at once.